Sessions in self-hosted Claude Managed Agents may call an MCP server with a different credential than intended, or with none, after an operator performs a restore, for example while rolling back an upgrade. This happens when the restore has taken away the vault credential that tied that MCP server to a workload authorization grant, a beta feature. That credential is the one of type `wag`.